**`anthropic_effective_spend_limits`: the workspace variant gives only an ID, no name or other fields. Correct?**

Correct. In this data source from the Anthropic Terraform provider (public beta), the `workspace` variant has a single attribute, `workspace_id`. It is a read-only String, documented as the "Tagged ID of the workspace the spend limit applies to." The variant appears in two places on each row of the read-only `items` list, once under `scope` and once under `source`, and it is defined the same way in both. So the values are at `items.scope.workspace.workspace_id` and `items.source.workspace.workspace_id`, and the schema lists nothing else inside `workspace`.